Last quarter, a coworking-space booking service switched its agent servers from a fixed database password to token logins, but nobody revisited the security options at the end of the connection string. They include `ssl` and `channel_binding=require`. An upgrade is next.

Both options would keep self-hosted Claude Managed Agents from starting, whichever release the upgrade begins from. Two rules apply:

- **TLS:** Configure it with the `sslmode` parameter instead of `ssl`.
- **Channel binding:** Delete `channel_binding=require` if the login uses a token or any other method besides a SCRAM password.

Since this service logs in with a token, its developer replaces `ssl` with `sslmode` and removes `channel_binding=require` in the new release's files. A deployment that logs in with a SCRAM password doesn't have to delete the channel binding option, but the `sslmode` rule holds for it too.